**"Allow for this task"**

"Allow for this task" is a choice on approval cards, the prompts in which Claude asks before using a tool. Claude Desktop v19.28495.1 (2026-12-15) added it for third-party (3P) deployments, on the cards for write tools of the built-in GitHub and Microsoft 365 connectors. It appears in tasks and chats outside Auto. Tools that send messages or change events still ask every time. To have Claude always ask for another tool, set that tool to `ask` in `toolPolicy`.